One partner for Claude OpenTelemetry traces is described by a sequence that runs from building an agent through observing and evaluating it to optimizing it. That partner is Amazon CloudWatch Omni. A developer working on Claude agents can send it traces from the Claude API or the Anthropic SDK over the OpenTelemetry Protocol (OTLP). It is one of 19 named partners, and other OTLP-compatible platforms can receive the same traces.